The email-sequence skill in the Marketing plugin (Anthropic's knowledge-work-plugins repository) handles brand voice in two ways. If a voice is configured in local settings, Claude is to apply it automatically and tell the user. If none is configured, Claude is to ask: "Do you have brand voice guidelines I should follow? If not, I'll use a clear, conversational professional tone."